The served-model assertion in a `/claude-api build-eval` runner compares the `model` in the API response with the model requested, and fails the attempt loudly on a mismatch. The only tolerated difference is documented resolution of an alias to a snapshot. Rows in `results.jsonl` likewise store the response's `model`, never the configured one. The check exists because a silent substitution, such as a provider fallback or capacity reroute, invalidates the comparison. Since fallback may leave no sign in response fields, aggregate figures should also be checked against the provider's usage or billing records where those are exposed.